**`auto_raise`, `scope` and `source` inside `spend_summary`**

`auto_raise`, `scope` and `source` are nested objects within `spend_summary` in the example response of List Spend Limit Increase Requests (`GET /v1/organizations/spend_limit_increase_requests`), a beta organization endpoint of the Claude API. `auto_raise` holds `expires_at`, `reverts_to` and `spend_limit_increase_request_id`. In the example, `scope` and `source` each pair a `type` of `"user"` with a `user_id`.

```json
{
  "auto_raise": {
    "expires_at": "2019-12-27T18:11:19.117Z",
    "reverts_to": {
      "amount": "50000",
      "type": "amount"
    },
    "spend_limit_increase_request_id": "spend_limit_increase_request_id"
  },
  "scope": {
    "type": "user",
    "user_id": "user_01WxYzAbCdEfGhJkMnPqRsTu"
  },
  "source": {
    "type": "user",
    "user_id": "user_01WxYzAbCdEfGhJkMnPqRsTu"
  }
}
```